**No self-update in the Claude desktop app on Linux**

Waiting for the Claude desktop app to upgrade itself on Ubuntu or Debian won't work, because the Linux beta has no self-update. New versions travel the same way as other system packages, provided Anthropic's apt repository is registered. A user can accept them in the distribution's graphical software updater, or open a terminal and run the standard pair of commands, `sudo apt update && sudo apt upgrade`.